In Python, `client.beta.agents.create` takes `name`, `model` and `tools` and creates a Claude Managed Agents (beta) agent together with its tool configuration. The toolset entry below enables the built-in toolset, `agent_toolset_20260401`, except for `web_fetch`, the tool that fetches content from a URL. The agent runs on `claude-opus-5-6`, and `client` is the Python SDK client.

```python
agent = client.beta.agents.create(
    name="Coding Assistant",
    model="claude-opus-5-6",
    tools=[
        {
            "type": "agent_toolset_20260401",
            "configs": [
                {"name": "web_fetch", "enabled": False},
            ],
        },
    ],
)
```